**Decision guide: staying on Claude Opus 4.7 or moving to Claude Opus 5.6**

Claude Opus 4.7 is a legacy model. You can still call it, but Claude Opus 5.6 is the current Opus model, and Anthropic suggests that you consider the migration. These points frame the choice.

**What stays the same.** Both models offer a 1M-token context window and 128K tokens of maximum output on the synchronous Messages API.

**What costs less.** Opus 5.6 is priced at $4 per million input tokens and $20 per million output tokens. Opus 4.7 is priced at $5 and $25.

**What the model knows.** The reliable knowledge cutoff is the date through which a model's knowledge is most extensive and reliable. It is January 2026 for Opus 4.7, whose training data cutoff is also January 2026. For Opus 5.6 the reliable knowledge cutoff is October 2026.

**How thinking is controlled.** Adaptive thinking lets the model decide how much to think, and the effort parameter steers that decision. Opus 4.7 uses adaptive thinking with a default effort of `high` on the Claude API. On Opus 5.6 adaptive thinking is always on and the default effort is `medium`. A request that leaves effort unset runs at a different level after the switch.

**How much time you have.** Opus 4.7, released April 16, 2026, will not be retired before April 16, 2027, so a migration can be planned against that earliest date.